# Troubleshooting: a 400 after switching Claude models mid-conversation

**Symptom.** A conversation that replays `thinking` blocks on the Claude API returns a 400 when it moves to another model or moves back. Changing `model` is not an edit to the history, so look for one of these causes.

## The error concerns a thinking block

The prefix check confirms that content before a replayed block has not changed. If each model has its own system prompt or tool set, the check fails whenever one model that runs it reads blocks from another that runs it. With `prefix_mismatch_behavior` set to `"error"`, these results were observed on 2026-12-16 on the Claude API:

- Claude Sonnet 5.5 to Claude Opus 5.5: 400 on the switch.
- Claude Opus 5.5 to Claude Sonnet 5.5 and back: 400 on the return.

Sonnet 5.5's block triggers the error in both routes. Under `"drop_block"`, only the other model's blocks are dropped. Fix it by giving both models the same `system` and `tools`.

## The error text names the `thinking` field

This is request validation, not a binding failure: the target model rejects the `thinking` configuration. Leave `messages` as they are and choose a setting that each model in the route accepts. If the request carries `block_binding`, remember that the object is accepted only where the `thinking` type allows it, which means `adaptive` on every model that runs the check.

## The history contains `role: "system"` messages

Only the models listed on the Mid-conversation system messages page accept these. An unlisted model, such as Claude Sonnet 5, does not, and the same holds for `tool_addition`, `tool_removal` and `clear_at`, which come with them. Omit the messages from that model's requests alone.